**Ending an Activity Feed export loop at the right moment**

Many pagination loops stop as soon as a response holds fewer items than requested. Applied to the Compliance API Activity Feed, that shortcut can leave activities unread, because an undersized page may be followed by more. The guidance published on December 8, 2026 was to ignore the count and test a different signal: request another page each time, and exit only when `has_more` equals `false`.